Designers at a furniture maker have been stuck on an old version of a company plugin. Andre, the IT lead, finds that his token script stops to ask for a password and sometimes takes a minute to finish.

That script is the `credentialHelper` of their plugin marketplace, the `marketplace.json` catalog that Claude Desktop on 3P syncs to each device. Claude Desktop runs the executable as the signed-in OS user at each fetch and each update check. It must exit with code `0` within 30 seconds, and it must not prompt. When a run fails, users keep the version that they have, which matches what the designers see.

Andre removes the prompt and makes sure an ordinary signed-in account can run the script. He also makes it fast, because a new session waits only 5 seconds for an update check.